**Q: Zoom Video SDK, Windows. Getting `error C2039: 'uint32_t': is not a member of 'std'`. Why?**

The Zoom Video SDK for Windows headers use the integer type `uint32_t` without including `<cstdint>`, the standard header they need for it. The Build Errors Guide in the Zoom plugin, part of Anthropic's knowledge-work-plugins repository, gives this as the cause of the C2039 message. Its fix is to include `<cstdint>` yourself, placed after `<windows.h>` and before any SDK header:

```cpp
#include <windows.h>
#include <cstdint>      // Add this!
#include "zoom_video_sdk_api.h"
```

Position matters here. The guide stresses that the line goes before the SDK headers, and its required include order puts `<windows.h>` first and `<cstdint>` second.